**Q: I launch Claude Code from scripts and a cloud environment where nobody types slash commands. How do I control compaction there?**

Set the `CLAUDE_CODE_AUTO_COMPACT_WINDOW` environment variable to a token count:

```bash
CLAUDE_CODE_AUTO_COMPACT_WINDOW=200000 claude
```

The value sets the auto-compact window, which is how full the context may get before Claude Code compacts. This variable outranks the other three methods: the `/autocompact` command, the `--autocompact` flag and the `autoCompactWindow` setting. The exception is a value that Claude Code ignores as unusable, in which case those other methods apply.

While the variable is in effect, running `/autocompact` reports the override and saves nothing, so unset the variable first if you want to save a size.